Priya maintains a Claude Code plugin for her team's database migrations. After every change she opens a session, types the same dozen requests, and notes in a spreadsheet whether the outcome looked right. Two runs never compare cleanly, and she has nothing tidy to show a reviewer.

The command that fits is `claude plugin eval`, which Claude Code 2.1.269 (September 11, 2026) added. It runs a plugin's eval suite, meaning the plugin's set of evaluation tests, against Claude Code and returns scored, reproducible results. The results come in two forms, JSON and an HTML report, so Priya can keep the JSON for her scripts and hand the report to her reviewer.

To see how to call it, she runs:

```
claude plugin eval --help
```

If the command is missing, `claude --version` shows whether her installed version is older than 2.1.269.